**`audioOption.connect` in the Zoom Video SDK for Windows**

`session_context.audioOption.connect` controls whether audio is connected at join time, and the best practice is to set it to `false`, with `audioOption.mute` set to `true`. Audio is then started inside the `onSessionJoin()` callback through `IZoomVideoSDKAudioHelper`. The Zoom plugin's video-sdk/windows skill says all official Zoom samples use this pattern, which separates session join from audio initialization for better reliability and error handling.

```cpp
// During join
session_context.audioOption.connect = false;  // Don't connect yet
session_context.audioOption.mute = true;

// In onSessionJoin() callback
void onSessionJoin() override {
    IZoomVideoSDKAudioHelper* audioHelper = video_sdk_obj->getAudioHelper();
    if (audioHelper) {
        audioHelper->startAudio();  // Connect now
    }
}
```